Reviewing a draft incident report from a workshop run, an engineering manager finds a tidy list of things to fix. Some entries say which group will do the work, some say how urgent they are, and a few say neither. He wants to know what a complete entry must contain.

The answer comes from the team conventions in Anthropic's "Ship Your First Managed Agent" workshop sample, which builds an SRE Agent on Claude Managed Agents for a fictional e-commerce stack. The file `memory-seed/postmortem-conventions.md` states: "Every action item has an owner team and a priority." Both fields are required on each action item in the postmortem, and the owner is a team. The manager sends back any entry that lacks either one.